**Q: Say a prospect answers halfway through my follow-up sequence, or I just get their vacation auto-reply. Do the remaining emails still go out on schedule?**

They shouldn't. The outreach-composer skill in Anthropic's Small Business plugin says any reply stops the follow-up sequence. That includes an out-of-office reply, which holds the sequence until it expires. Claude is told to hand the thread to the owner.

The skill's gotchas file names the opposite behavior, a sequence that runs on schedule regardless of replies, as the failure to avoid. Its reason: "Nothing says 'automated' more clearly than a 'just following up' arriving two days after the recipient already answered."